A legal-research startup runs long document reviews on Claude Managed Agents and wants its dashboard to show whether each job is working, retrying or being graded. The backend currently polls every session on a timer.

Managed Agents webhooks replace that polling: Anthropic POSTs to your HTTPS endpoint when a session changes state, and the payload's `data.type` names the event. Four types cover this dashboard:

- `session.status_run_started` fires on every transition to `running`, so it can fire more than once per session.
- `session.status_rescheduled` means a transient error occurred and the session is retrying automatically.
- `session.updated` means session properties such as name or configuration changed.
- `session.outcome_evaluation_ended` means the outcome grader finished one iteration.

Subscribe the endpoint to each type in Console under Manage -> Webhooks. Payloads hold only the event type and resource IDs, so fetch the session by `data.session_id` to display its current state.